**Q: I'm new to the Claude for Manufacturing plugin. What do I say to get the data-consolidate skill going, and when should it run?**

Describe the job in ordinary words. The data-consolidate skill, which joins a plant's exports and connector data into one dataset, is meant to be used when someone says any of these:

- "pull the data together"
- "consolidate the exports"
- "build the dataset"
- "join production to the ERP"
- "why don't these numbers match"

It is also meant to run before any reporting or quoting skill, since data-dependent skills read its dataset by default. The skill's own quick-start request is "Pull last month's production together with the ERP." ERP here means the plant's enterprise resource planning system, NetSuite or Infor M3.